Getting a user into a Zoom Video SDK session takes three ordered steps in the Next.js App Router sample of the partner-built Zoom plugin for Claude (Anthropic's knowledge-work-plugins repository). First, the browser sends `JSON.stringify({ topic, role: 1 })` by POST to `/api/signature` and reads `signature`, the signed session token, from the response. Second, it awaits `client.join(topic, signature, userName)`. Third, once joined, it calls `client.getMediaStream()` and stores the result in state. The function in `app/video/page.tsx` that performs these steps is `joinSession`.